**The `compact_boundary` transcript entry**

`compact_boundary` is the subtype of the system entry that Claude Code writes to a subagent's transcript file when that subagent's context is compacted. A subagent is an assistant that handles a delegated task in its own context window. An entry looks like this:

```json
{
  "type": "system",
  "subtype": "compact_boundary",
  "compactMetadata": {
    "trigger": "auto",
    "preTokens": 167189
  }
}
```

Inside `compactMetadata`, `preTokens` reports how many tokens were used before the compaction occurred, which is 167189 in this entry.